Getting only the free text out of a Claude Code plugin's settings file means skipping past the second `---`, which closes the YAML frontmatter. Counting markers does this: every `---` line raises a counter and is left out of the output, and other lines print once the counter has reached 2.

```bash
BODY=$(awk '/^---$/{i++; next} i>=2' "$FILE")
```

`FILE` is the path of a `.claude/plugin-name.local.md` file. The command comes from the plugin-settings parsing reference in the plugin-dev toolkit, which states that a `---` inside the markdown body is an edge case the command handles.